The Claude for Google Workspace add-on, in public beta as of October 6, 2026, has two editing modes. "Ask before edits" is the default: each change appears as an approval card with a summary, and Claude waits for the user's approval before making the edit. In "Accept all edits" mode, Claude works through the task and applies changes without stopping.